**Q: Which tools does the UKG Bryte plugin expose to Claude? I want the exact names.**

The UKG Bryte plugin, which brings an organization's UKG HR and workforce data into Claude, provides three tools:

```
run_read_tool
run_write_tool
search_tool
```

As for what the plugin as a whole can do, it reads people data such as the employee directory and org charts, and time-off data such as balances and request status. Its write capability is submitting time-off requests, which happens only after the user confirms the details. Everything runs under the user's own UKG sign-in and is limited by that user's UKG permissions.